A hotel concierge bot checks room availability again and again during a long chat, and stale lookup results pile up in the history. Its Java developer wrote code to snip them out by hand and would like the platform to do that clearing.

Context editing fits, and it is a beta feature. In the Claude API Java SDK it is configured with `BetaContextManagementConfig`, a beta-endpoint type from `com.anthropic.models.beta.messages`. The request must go through `client.beta().messages()`.

```java
import com.anthropic.models.beta.messages.BetaContextManagementConfig;
import com.anthropic.models.beta.messages.MessageCreateParams;
```

The config is attached with `.contextManagement(BetaContextManagementConfig.builder()...)`. The edit strategy for clearing tool uses is `BetaClearToolUses20250919Edit`, and its trigger, a `BetaInputTokensTrigger`, is built separately and passed to the edit's builder. A bot that calls `client.messages()` today has to change both its client path and its `MessageCreateParams` import.